The WorkOS connector for Claude, the official connector for managing a WorkOS workspace in plain language, provides four tools. Its Claude marketplace listing gives their names as follows:

```
list_operations
mutate
query
whoami
```

The connector as a whole lets Claude query WorkOS data, take administrative actions, and discover which operations are supported.